Content that breaks a specific rule requirement or general prohibition as written cannot go out until fixed, and it receives a Fail. Where a problem is likely or depends on context missing from the review, and rewording, a qualifier or a disclosure may resolve it, the verdict is Flag and the review shows the fix. Acceptable content that could still get a best-practice improvement earns a Note. These three levels form the verdict rubric of the compliance checklist in Anthropic's Claude for Financial Advisors plugin.